"Retrieval Augmented Generation" is the section of the Claude Academy course "Claude on Google Cloud" that serves as an implementation guide for production RAG systems, RAG being the abbreviation of the section's title. Its topics are text chunking, embeddings, hybrid search with BM25, multi-index architectures, reranking and contextual retrieval. Learners use these techniques to develop RAG pipelines.